Level 1 content in an Agent Skill consists of metadata: the `name` and `description` fields from the Skill's YAML frontmatter. Claude always loads it at startup and includes it in the system prompt. Until the Skill is triggered, these two fields are the only part of it that occupies context, roughly 100 tokens per Skill. This is why many Skills can be installed without a context penalty.